Ledger Reconciliation is a TRES Finance report with the API type `RECONCILIATION_LEDGER`, filed under Reconciliation Reports. The report catalog of the tres-report-advisor skill, part of the TRES Finance plugin for Claude Code, calls it the most comprehensive reconciliation and says it has 5 check layers. The catalog's advice is to start from the Summary tab and drill down only if checks fail. It adds that Asset Roll Forward is the lighter report when a user needs only a simple roll-forward.